**Everything on our Security posture report reads `passed`, so I'm going to tell my manager all the recommended controls are implemented. Safe to say?**

Not from `passed` alone. In claude.ai Security posture, a person can attest Accepted risk (`accepted_risk`) on a control, stating that it is not in place and that the organization accepts the risk. While that attestation is in effect, an automatic or manual control counts as Passed, although nothing has been implemented.

A `passed` result can therefore mean the control meets its recommended value, was attested as Completed, or has an accepted risk in effect. Before reporting on implementation, find out which of your passing controls carry an accepted risk and list those separately.